**Agent hook response schema**

An agent hook (`type: "agent"`, experimental) in Claude Code answers with one of two JSON shapes. The first blocks the action and explains why, and the second is used otherwise:

```json
{ "ok": false, "reason": "..." }
```

```json
{ "ok": true }
```

On `ok: false`, Claude Code treats the result as it would a prompt hook with `continueOnBlock: true` on the same event. On `PreToolUse`, for example, the tool call is denied and the reason returns to Claude as the tool error so it can adjust and continue.